**Replacing "it seems better" with a measurement**

Omar works on a recipe assistant powered by Claude. After every prompt edit he retypes the same five questions and judges the answers by feel, so he never knows whether a change helped overall.

He needs an eval, a set of test cases for measuring how well the app performs. Claude Code v2.1.259 or later covers this with two subcommands of its bundled `/claude-api` skill, typed at the Claude Code prompt:

```text
/claude-api build-eval
/claude-api hillclimb
```

`build-eval` builds an eval set for a Claude-powered app. `hillclimb` iteratively improves the app against an existing eval. Since `hillclimb` works from an eval that already exists and Omar has none, he runs `build-eval` first and `hillclimb` afterward. A colleague whose app already has an eval can start with `hillclimb`.